# Glossary: four objects used with Claude API environment work items

The beta Environments Work endpoints of the Claude API manage the work items in an environment. These four objects describe what an item represents, how its metadata changes and what the server records about its lease.

**`BetaSessionWorkData`.** The work data for session work items, used when the work is a session that needs to be executed in a self-hosted environment. Its `type` is `"session"`, and its `id` string is the session identifier, such as `session_...`.

**`BetaSelfHostedWorkUpdateRequest`.** The request to update a work item's metadata. The update operation is Update Work Item, `POST /v1/environments/{environment_id}/work/{work_id}`, which works with merge semantics. Its `metadata` field is a patch with three rules:

| What the request does | Result |
|---|---|
| Sets a key to a string | The key is upserted |
| Sets a key to null | The key is deleted |
| Omits `metadata` | Existing metadata is preserved |

**`BetaWorkLeaseState`.** A work item's lease as the server holds it. The object has four fields. `last_heartbeat` holds the stored heartbeat's RFC 3339 timestamp, or null when no heartbeat has occurred; `lease_extended` is a boolean; `state` is the work item's current state; and `ttl_seconds` is the lease's TTL.

**`BetaHeartbeatPreconditionFailedErrorDetails`.** The details that describe a refused heartbeat. One field is `error_code: "heartbeat_precondition_failed"`, and the other is `current_state`, which embeds a `BetaWorkLeaseState`. Inside this object `lease_extended` is never true, since a heartbeat that the server refuses does not extend the lease.